`AGENTS.md` and `.claude/AGENTS.md` files load at two different moments in Claude Code v2.1.277 or later, provided the project has no `CLAUDE.md`, `.claude/CLAUDE.md`, or `CLAUDE.local.md` in the working directory or above it. At session start, Claude reads every such file in the working directory and the directories above it. A subdirectory's `AGENTS.md` arrives later, when Claude opens a file in that subdirectory with the Read tool, and only if the subdirectory has none of the three `CLAUDE.md` files of its own.